`computer_toolset_20260801`, the toolset form of Anthropic's computer use tool, has the model call each computer action as its own tool. In such a call, `tool_use.name` holds the name of the member tool, for example `left_click` or `screenshot`. The block also carries this field:

```
toolset_name: "computer"
```

The input consists of that action's parameters, with no `action` discriminator. The Anthropic Computer Use Demo README documents this call shape.